**Code review: a Python ranker for summary indexed documents**

The pull request below adds search over a corpus of long commercial leases using the Claude API's Python SDK and `claude-opus-5-6`. Here `client` is the SDK client and `corpus` maps document names to their text.

```python
def ask(client, prompt):
    response = client.messages.create(
        model="claude-opus-5-6",
        max_tokens=16000,
        messages=[{"role": "user", "content": prompt}],
    )
    return next(block.text for block in response.content if block.type == "text")


def rank(client, query, corpus):
    listing = "\n".join(f"{name}: {text}" for name, text in corpus.items())
    return ask(client, f"Rank these by relevance to: {query}\n\n{listing}")
```

**Comment 1: the summarizing step is missing.** Summary indexed documents, an advanced form of retrieval-augmented generation (RAG), gives Claude two tasks in sequence. Claude condenses each document in the corpus into a concise summary, and afterwards it ranks those summaries by relevance to the query. This draft hands over full lease text, so it skips the first task. A fix:

```python
summaries = {
    name: ask(client, f"Write a concise summary:\n\n{text}")
    for name, text in corpus.items()
}
print(rank(client, "Which leases allow subletting?", summaries))
```

**Comment 2: the choice of technique is sound.** RAG is how an LLM normally searches a collection, but a basic version might fall short when files are large or when retrieving precisely the right information is crucial. Both conditions describe this project. Relative to traditional RAG methods, the summary indexed approach ranks documents more efficiently and needs less context.

**Comment 3: compare with the worked version.** The snippets above are a sketch. The Claude Cookbook summarization recipe (https://platform.claude.com/cookbook/capabilities-summarization-guide) devotes a part to summary indexed documents with a code-based example, alongside a fully implemented contract summarizer.